A ski resort's morning-report tool shows a single light per helper agent, either busy or done. Staff complain that a helper marked done was merely waiting for approval, while another done helper can no longer be given anything to do.

Claude Managed Agents (beta) tracks each session thread, the place where one agent of a multiagent session works, with three status events on the primary stream:

- `session.thread_status_running`: the thread started activity.
- `session.thread_status_idle`: the agent is awaiting input. A `stop_reason` says why it stopped.
- `session.thread_status_terminated`: the thread accepts no further input. Examples are a thread that was archived, one that hit an unrecoverable error, and an advisor thread whose consultation ended.

The light needs three states, with `stop_reason` displayed beside idle ones. Terminated shouldn't be colored as a failure automatically, since archiving and finished consultations produce the same event.